The Team plan credit pool combines the monthly Claude API credits for all seats on a Claude Team plan, at $20 USD per Standard seat and $100 USD per Premium seat, and it stays capped at $500 USD. Adding and removing seats affect it on different schedules. An added seat counts from the next billing month's credit. A removed seat stays on the plan until the plan renews, so the credit might be lower after that renewal.